**Q: New to MCP tunnels in Claude Enterprise. I have a CA and a server cert from it. Can I deploy the cert now and register the CA afterward?**

Do it in the opposite order. Add the certificate authority (CA) to the MCP tunnel first, then deploy a server certificate that it issued. Requests fail unless the issuing CA is active on the tunnel, so deploying first leaves you with failing requests until the CA is added.

Adding the CA takes three things:

* OpenSSL 3.
* An Owner, who uploads the certificate.
* The file `ca.crt`, from a CA that is dedicated to the tunnel and meets the CA certificate requirements.

Because the CA must be dedicated to the tunnel, one that you also use for other purposes doesn't qualify.